Scores for six variants of a Claude-powered résumé screener sit in a neat column, yet the founder wants a plain explanation of what is working. The engineer has been writing it from memory, mostly about the latest experiment.

Claude's eval hill-climbing loop produces that explanation in `narrative.md`, a model-authored running executive summary of every harness change and its effect so far, covering more than the most recent round. It is built by reading all of the `vN/change.md` rationales and all of the `vN/summary.json` results, where `vN/` is the directory for round N. The result is one short paragraph that says which variant is currently winning and why, in terms of the changes. A typical sentence reads: "v4 has the best recall, but v3's prompt tightening traded a little recall for precision and nets the higher overall score."